A green test result for the Anthropic SDK for Java can mean nothing if no mock server was available. Most of the tests rely on that server, which is generated from the OpenAPI spec, and without it a large number of them are never executed. Contributors should confirm that the number of tests looks complete, according to the CONTRIBUTING.md of the anthropics/anthropic-sdk-java repository.